**Three workspaces, three confirmations**

Enabling Enterprise Frontier Safeguards (EFS) on three Claude Platform workspaces means meeting the same extra prompt three times, for one group of customers. The group consists of organizations that already have access to the EFS beta and that have a Business Associate Agreement (BAA) with Anthropic together with a Legacy Zero Data Retention (ZDR) arrangement. For them, the Claude Console displays a required checkbox about protected health information whenever EFS is turned on for a workspace.